A two-person agency has four sites to build with Claude this month: an arcade bar, a networking hardware vendor, a plant nursery and a meditation studio. They need a different backdrop idea for each.

The `<use_creative_backgrounds>` block of `FRONTEND_AESTHETICS_GUIDE.md`, in Anthropic's archived repository `anthropics/riv2025-long-horizon-coding-agent-demo`, pairs four contexts with suitable patterns:

```
Match patterns to context:
- Retro/Gaming: Animated grids, scan lines, neon glows
- Tech/Cyber: Circuit patterns, data streams, matrix effects
- Nature/Organic: Particle effects, flowing shapes
- Minimal: Subtle gradients, breathing effects
```

The guide asks for contextually appropriate backgrounds, and this list is how it spells that out. Applied to the agency's clients, the arcade bar could take scan lines or neon glows and the hardware vendor circuit patterns or data streams. The nursery fits particle effects or flowing shapes, and the studio suits subtle gradients or breathing effects.